A developer is adding a debug panel to a video game studio's build assistant. She wants to show what Claude looked for in the tool catalog and how many results it asked for, but her parser finds different keys in two deployments.

Both deployments use the Claude API's tool search tool (Claude 4.5 and later models), with different variants. The search sits in the `input` of the `server_tool_use` block, which records Claude's call. The regex variant puts it under `pattern`, and the BM25 variant under `query`. A regex call's `input` can look like this:

```json
{ "pattern": "build", "limit": 10 }
```

The `limit` key is optional and is set by Claude in its search input. It is an integer from 1 to 10,000 that caps how many matching tools come back. When it is absent, the default is 5, which her panel can display.